Debug dumps full of struct names are what visitors to a museum's exhibit-guide kiosk currently see, because its Rust program prints every incoming item whole. The developer wants just the sentences that the agent wrote.

Claude Managed Agents (beta) delivers that text in one event type. In the Rust SDK it is the `AgentMessage` variant of `BetaManagedAgentsStreamSessionEvents`. The message's `content` holds content blocks of type `BetaManagedAgentsAgentMessageContentBlock`, so the program loops over them, keeps those that match `Text`, and reads the `text` field of each. In this loop, `stream` comes from `events.stream(&session.id).await?`:

```rust
use anthropic::types::beta::sessions::events::{
    BetaManagedAgentsAgentMessageContentBlock as Block,
    BetaManagedAgentsStreamSessionEvents as Event,
};

while let Some(event) = stream.try_next().await? {
    match event {
        Event::AgentMessage(message) => {
            for block in message.content {
                if let Block::Text(block) = block {
                    println!("{}", block.text);
                }
            }
        }
        _ => {}
    }
}
```

The `if let` skips any block that is not text.